**Our existing Claude Enterprise MCP tunnel just gained another install via Docker Compose. Claude's tool call succeeded on the first try, so the new one's good, right?**

A successful call counts for the new install only if that install's own log recorded it. In the new deployment's directory, run this within 2 minutes of the call:

```bash
docker compose logs --since 2m mcp-proxy | grep "request completed"
```

You're looking for a `request completed` line from this install's proxy, `mcp-proxy`, with status `200` or `202`. If there isn't one, have the member ask Claude to use the connector's tool again and recheck. Keep repeating the test until this specific install logs that line.